A maker of industrial label printers runs an identity provider that is not reachable from the public internet, so its signing keys are uploaded to Anthropic directly. The team wants automation to keep that registration current, and plans to reuse the same registration for the powerful job that administers everything else.

Sharing it would block the automation. In Workload Identity Federation (WIF), the registration is a federation issuer (`fdis_...`). Once an issuer backs a federation rule whose `oauth_scope` is anything besides `workspace:developer` or `workspace:inference`, such as `org:admin` or `workspace:manage_tunnels`, an OAuth caller of the Claude Admin API cannot update that issuer.

Anthropic suggests registering a dedicated issuer for the bootstrap rule, the one that lets a workload manage WIF. The issuer behind the workspace-scoped rules then stays updatable with `POST /v1/organizations/federation_issuers/{issuer_id}`.